A graduate student wants to check that the policy tooling installs and passes its tests before she sets up any credentials.

The `openshell-policy` quickstart in anthropics/claude-quickstarts allows this: installing `agentpolicy` and running its tests need no API access and no NVIDIA OpenShell. `make dev` builds a `.venv` with `agentpolicy` and generates the OpenShell gRPC client.

```sh
cd managed-agents/self-hosted-sandboxes/openshell-policy
make dev
make test
source .venv/bin/activate
make keys
make check
```

The last two commands are the second step, signing the ceiling, which is the maximum network access a profile may hold. `make keys` makes a demo copy of `policy/` in `state/demo`, creates a local key trusted there, and signs every ceiling. `make check` verifies each signature and proves each profile's grants inside its ceiling. The demo's `policy/profiles/hello/ceiling.yaml` lets curl read `example.com` and nothing else.